The written-consent skill in Anthropic's corporate-legal plugin (GitHub repository anthropics/claude-for-legal) lists the phrases it is meant for: "written consent", "unanimous consent", "board consent", "consent in lieu" and "UWC". It also applies when a user describes an action that needs board approval without a meeting. Its argument is a description of that action, as the hint in its front matter shows:

```
argument-hint: "[describe the action needing board approval]"
```